The Compliance API's `DELETE` endpoints hard-delete content, and whoever calls the endpoint controls that outcome. Nothing is retained afterward, and no recovery window exists in which to reverse the call. Any workflow that might issue a hard-delete, such as one enforcing data loss prevention rules, should retrieve the target content and archive it before sending the request.